`/claude-api cost-optimize` lowered cost on OfficeQA Pro and SWE-bench Verified in Anthropic's runs, which used Opus 5.5 as the baseline. For OfficeQA Pro, the Claude Code command applied the Batch API and trimmed oversized documents to their most relevant sections, reducing cost by ~72% with no significant change in the score. For SWE-bench Verified it found prompt caching already applied, so the ~24% saving came from setting effort to medium and constraining the agent's output to a few concise sentences.